One Cowork skill can serve users of Asana, Linear or Jira if its text names the category rather than the product. An instruction such as "Post a summary to ~~chat in the team channel." leaves the chat tool open until customization, when the cowork-plugin-customizer skill substitutes specific tool names. Skills and agents both use this convention, which the create-cowork-plugin skill in Anthropic's knowledge-work-plugins repository calls `~~` placeholders, as in `~~chat` and `~~project tracker`.